# Sessions that outlive a process

A session in the Claude Agent SDK for TypeScript can be stored, continued by a later process, forked, or have its files rewound. Several releases changed what an app sees in these operations.

An app that keeps sessions in its own storage does so through a `SessionStore` adapter. To test one, version 0.3.345 added the entry point `@anthropic-ai/claude-agent-sdk/testing`. It is in alpha, and it exports `runSessionStoreConformance`, which works in any test runner.

What an adapter stores can grow between releases. Version 0.3.337 introduced `api-request-route` entries, which are written to transcripts and to session stores and name the API provider that a conversation may have used. When a session is forked with `forkSession`, the entries are copied.

Tasks raise a separate question, because a process can end while a task is still running. A `task_notification` message closes a task that an earlier process left unfinished. In 0.3.337 this message gained two fields: `reason: "unfinished_at_resume"` and `task_type`. An app can use the reason to tell this kind of closing apart from other notifications.

Rewinding changed in a smaller way. Before 0.3.337, the error of a failed `rewindFiles()` had "Failed to rewind: " in front of the reason. That release dropped the prefix, so the error holds the reason alone. Code that detects a failure by matching the old prefix no longer finds it, and an interface that wants introductory wording supplies its own.